# Handover note: the monthly chargeback after a reorganization

You are taking over the report that splits Claude cost among the child organizations linked under our parent organization. It uses the beta Usage and Cost Analytics API through the Python SDK, with a `read:analytics` key created at the parent level. The October 2026 run looks like this:

```python
import anthropic

client = anthropic.Anthropic()

rows = client.beta.organization.analytics.cost.list(
    starting_at="2026-10-01T00:00:00Z",
    ending_at="2026-11-01T00:00:00Z",
    group_by=["organization_id"],
    limit=100,
)

for row in rows:
    print(f"{row.group.organization_id}: {row.cost.amount} cents")
```

Remember that `row.cost.amount` is in cents, not dollars.

Grouping by `organization_id` is what gives each child its own row. To restrict the report to particular children, list their IDs in `organization_ids[]`. Only a parent's key can use these two parameters, and an ID that isn't one of our children matches nothing.

One organization was linked under the parent in mid-October and another left. The report reflects whoever is a child at the moment of the request. The newcomer therefore shows cost for all of October, including the days before it joined, and the organization that left is absent even for the days it was with us. Any child with HIPAA readiness enabled would also be left out, with nothing in the response to say so.

Timing matters too. Figures typically refresh within 4 hours of the usage and can take up to 24 hours. They can change afterward, and no fixed date makes a month final, so a rerun may not match the saved copy. If you worked with the legacy Usage and Cost API, its usage data typically appears within about 30 minutes and its cost data is daily.